Disallowing Anthropic's bots is one of the options site owners have for blocking a website from Claude web search. It applies to all content types. That scope is broader than the robots.txt method aimed at the bots of Anthropic's search partners, which is applicable to images and video. Anthropic publishes separate instructions that explain how to disallow its bots.